Three confirmations are enough for a recorded fact to be proposed for the team's own runbook or policy doc, and a fact that has grown into a procedure qualifies as well. The decision to accept rests with a person, and a dated pointer stays behind where the fact was recorded. That record is the oncall memory, the shared set of team oncall notes that the claude-tag-oncall plugin for @Claude Tag in Slack maintains, and the step is called promotion.